To bring Clarivate's human-curated global regulatory content on chemistry, manufacturing and controls (CMC) into Claude, there is a connector built on the Model Context Protocol (MCP). Clarivate's Cortellis CMC Intelligence powers it. The connector appears in the Claude marketplace on claude.com under the name Cortellis CMC Intelligence, with an "Add to Claude" option on its listing page.